Every Monday, a finance associate edits the dates in a saved CRM query so that it covers the past thirty days, and he wants to stop doing that by hand. SOQL, the Salesforce query language, supports relative date literals, listed in the API reference of the salesforce plugin in Anthropic's claude-tag-plugins repository. Fixed ones include `TODAY`, `YESTERDAY`, `THIS_MONTH`, `LAST_QUARTER` and `THIS_FISCAL_YEAR`. Others take a number `n`, such as `LAST_N_DAYS:n`, `NEXT_N_DAYS:n`, `N_DAYS_AGO:n` and `LAST_N_FISCAL_QUARTERS:n`, so his weekly query can use `LAST_N_DAYS:30`. When he does need a specific day or moment, the literal is written unquoted: `YYYY-MM-DD` for a date and `YYYY-MM-DDThh:mm:ssZ` for a datetime.